**Post-incident review: an environment key found in a build log**

*Context.* Our team runs Claude Managed Agents (beta) with self-hosted sandboxes. Our worker, the process that picks up work for agent sessions, authenticates with the environment service key, `ANTHROPIC_ENVIRONMENT_KEY`. That key authorizes polling the environment's work queue and submitting results back to sessions.

*What happened.* An engineer reading an old image build log saw the key printed in it. A third-party build step had echoed its environment.

*Where we lost time.* The first responder waited to see whether Anthropic would flag the key. That expectation was wrong. Anthropic can detect anomalous usage patterns, but it has no way to know that a key was compromised, so noticing a leak is our job. Suspicion alone is enough reason to revoke the key and generate a replacement immediately.

*What went as expected.* The second responder revoked the key. Revocation is validated on every request, so the old key stopped working on the worker's next call. We then gave the worker the replacement key.

*An open question.* Someone asked whether Anthropic could confirm that the build step had left the image itself untouched. It cannot. Anthropic inspects neither our sandbox image nor our runtime, which means it can't verify our worker build, and a supply-chain compromise in the image would be undetectable from its side. We audited and rebuilt the image ourselves.

*Action items.*

1. The runbook now says to revoke and replace the key on suspicion, without waiting for outside confirmation.
2. The key lives in a secrets manager and stays out of environment files and sandbox images.
3. A named owner reviews the image's dependencies before each release.